Permanent removal of chats, files, projects and code artifacts through the Compliance API is possible for a key that holds the `delete:compliance_user_data` scope. Visibility into every session transcript, chat, file and project across the covered organizations, including material that the primary owner hasn't viewed, comes from a different scope on a Compliance Access Key: `read:compliance_user_data`.